Guessing is ruled out when a proposed translation in a gap inventory cannot survive review. Under Anthropic's Claude Code Migration Kit, an entry refuted with evidence by a skeptic reviewer gets exactly one revision and one resubmission. A dispute that persists is handed to the human: the row still enters the per-site table, carrying the question that needs answering, and its status is set to UNKNOWN.